The `write:ip_allowlist` scope on a Claude Enterprise Admin API key stays usable after the key's creator changes role or leaves, so the key can still read and replace the organization's IP allowlist through the beta Admin API. Keep such a key in a secrets manager, and delete it when you no longer use it. For tools in Claude Enterprise that only read the list, grant `read:ip_allowlist`, which allows reading and not replacing.